`error LNK2019: unresolved external symbol "CreateZoomVideoSDKObj"` means that the library of the Zoom Video SDK for Windows is not linked into the project. The Zoom plugin's Build Errors Guide gives a fix in two steps. First, add the SDK's library folder to Additional Library Directories:

```
$(SolutionDir)SDK\lib
```

Second, add the library file to Additional Dependencies:

```
sdk.lib
```